Some publishing surfaces, the Artifact tool among them, wrap content in a document skeleton of their own. For such a surface, a skill in Anthropic's small-business plugin takes just the styles and body content from the plugin's example page and leaves behind the doctype, html, head and body tags. The example has those tags because it is a standalone file that has to open in a browser. It shows all the house-style components in one complete working page, and it is stored in the plugin's `shared` directory as `reference/artifact-example.html`.